The use-case-triage skill, part of the ai-governance-legal plugin in the GitHub repository anthropics/claude-for-legal, sorts a proposed AI use case into one of three buckets at Step 4 of its process: APPROVED, CONDITIONAL or NOT APPROVED. The buckets, the red-line definitions and the list of controls required for a CONDITIONAL result all come from the team's practice profile, the file at `~/.claude/plugins/config/claude-for-legal/ai-governance-legal/CLAUDE.md`, under the headings `## AI use case triage criteria` and `## Use case registry`.